Five hundred lines is the figure to watch as an Agent Skill's instructions grow. Staying below it is recommended for optimal performance, and nearing it is the signal to move material into separate files that Claude reads as needed, such as `examples.md` for usage examples. The 500-line guideline applies to the body of `SKILL.md`, the Skill's main instruction file.